# Troubleshooting: a repository's sandbox entry has no effect in Claude Code

**Symptom.** A repository adds a host, a write path or an excluded command in `.claude/settings.json` or `.claude/settings.local.json`, but commands in Claude Code's Bash sandbox (the operating-system limits on Claude's shell commands) behave as if the entry were missing. No message explains why. Developers might see no notice when Claude Code ignores a repository entry.

**Check whether an organization policy applies.** Run `/status` at the Claude Code prompt. `Enterprise managed settings` on the `Setting sources` line means that a managed policy loaded.

**Likely cause.** Claude Code v2.1.285 or later ignores some repository entries when managed settings set `sandbox.enabled` to `true` and one more condition holds:

* `sandbox.network.allowManagedDomainsOnly` is `true`, or
* `sandbox.allowUnsandboxedCommands` is `false`. That `false` can also come from the `--settings` flag, unless managed settings set the key to `true`.

Either condition is enough. Lists, ports, write paths and hosts are then dropped for sandboxed commands as follows:

| What the repository set | What is ignored |
| - | - |
| `excludedCommands`, `ignoreViolations`, `allowedDomains`, `allowUnixSockets`, `allowMachLookup` | List entries |
| `httpProxyPort`, `socksProxyPort` | Port values |
| `allowWrite`, `Edit` allow rules, `additionalDirectories` | Write paths |
| `WebFetch` allow rules | Hosts |

Certain boolean values and `allowRead` paths are ignored as well.

**Fix.** If the repository needs the entry, ask the administrator to move it to managed settings.